With ten detailed customer profiles finished, the technical lead at a veterinary records startup still has to decide what to build next quarter. The profiles came from a workflow integration audit, an exercise in Anthropic's "The Founder's Playbook: Building an AI-Native Startup" that documents, for each of the top ten customers, the automations built, the integrations depended on, the team workflows running through the product, and an estimated switching cost. The guide's next step is to ask Claude to identify the patterns across the group. Two questions frame the request. The first asks what types of integration create the deepest lock-in for this specific product, meaning what makes it hardest to leave. The second asks what the startup could build or enable to deepen integration for customers who are currently at the surface.